**A pilot that inspects nobody**

At a manufacturing company, an engineer set up a limited trial of an AI security server for Claude Enterprise prompts. A day later the server has received no prompts from employees. She had assumed the broad "power user" custom role would be included automatically, since it can use everything.

The trial uses Inference hooks, which send requests to the server for an allow or deny verdict, with **Inspect** set to **Only selected roles**. Two rules explain the quiet. If no member set to **Custom roles** is assigned a selected role, no member is inspected. And a custom role whose **Capability access** is **All capabilities** or **All generally available** gets no special treatment: it counts only when selected, like any other role.

She should add the power user role in the selector under **Inspect** and confirm its holders are set to **Custom roles**.